**Q: As far as I know, custom agents in Claude Code can't have lasting memory. Has that changed?**

It changed in Claude Code 2.1.33, released February 6, 2026. That version added support for a `memory` field in agent frontmatter, the block of fields at the top of an agent definition. The field enabled persistent memory for the agent, with one of three scopes: `user`, `project` or `local`. This frontmatter selects the project scope:

```yaml
---
memory: project
---
```

Swap in `user` or `local` to choose one of the other two scopes. If the field seems to do nothing, run `claude --version` and confirm that you have 2.1.33 or later.